Lucía's mobile app depends on two sibling folders, one with shared code and one with design tokens. She wants the tasks she runs in parallel with Claude Code to reach both, and her instinct is to list the folders one after another behind a single flag.

That form isn't supported by `claude agents`, the command that opens agent view (research preview) for dispatching background sessions. The space-separated style, such as `--add-dir a b c`, has to be replaced by one flag per value:

```bash
claude agents --add-dir ../shared-lib --add-dir ../design-tokens
```

`--add-dir <path>` grants file access to an additional directory. The same once-per-value rule covers `--plugin-dir <path>`, which loads a plugin from a local directory, and `--mcp-config <file-or-json>`, which loads MCP servers from a config file or JSON string. Two plugins mean writing `--plugin-dir` twice.